The QuickBooks reconciliation reference (`quickbooks-reconcile.md`) belongs to the month-end-prep skill in Anthropic's small-business plugin, which is published in the GitHub repository anthropics/knowledge-work-plugins. It names two QuickBooks reports for Claude to pull for the target month. The first is the Profit and Loss report, a summary of revenue, expenses and net income. The second is the Transaction List by Date report, or an equivalent transaction register, which lists the month's individual transactions.